**Q: Can Claude Science run stuff on my laptop instead of the cloud? And will it be able to poke around all my files?**

Yes to the first. For smaller jobs, Claude Science can run code on your own computer through the Claude desktop app, and data stays loaded longer there than it does in the cloud. Enterprise users need their admin to turn this on first.

As for your files, on a Mac or Windows PC the code runs by default inside a virtual machine to help protect the computer. That keeps it apart from your other software and from any files you haven't added. GPU work and other large jobs are better suited to remote compute, such as an HPC cluster.